**Q: Isn't the non-promptable classification just about the main user interface? Ours is tightly restricted.**

The main interface is only one path. On Claude Platform, a non-promptable offering needs limits that the product enforces, and a limit does little if customers can reach Claude some other way that skips it. Those other ways are workarounds, and checking for them is one of the guardrails that keep limits working.

Consider a product whose web app has a limit while its API has none. That offering might still be promptable, however strict the web app is. List every route by which an end customer's input can get to Claude, and confirm that the limit applies on each one rather than only on the screen that most people use.